**When Zoom RTMS events start for a webinar, and what is left out**

The moment a Zoom webinar goes live to attendees is when RTMS events are expected, says the Zoom plugin's RTMS troubleshooting guide in Anthropic's knowledge-work-plugins repository. Two kinds of webinar data, Q&A and Polls, are not exposed through RTMS. An app also should not count on events during the webinar's practice session, because the guide notes that RTMS support is not documented for practice sessions.